Claude Code routines ship with access to the user's repos and connectors, which lets a developer package up an automation and set it to run on a schedule or trigger. Anthropic's April 14, 2026 announcement contrasted this with the earlier situation: developers already used Claude Code to automate the software development cycle, but they managed cron jobs, infrastructure and additional tooling like MCP servers themselves.